**My colleague sees Encryption keys in the Console and I can't find it**

*A teammate sent me to the Data retention page in the Claude Console to look at our encryption keys. I've scrolled the whole thing twice and there's no such section. We're supposedly looking at the same page, so what is she doing differently?*

Check the dropdown menu at the top of the Data retention page. To see the **Encryption keys** section, which covers customer-managed encryption keys (CMEK), select **Organization** from that menu.

If **Organization** is selected and the section still doesn't appear, there are two remaining explanations: your role doesn't include the section, or CMEK isn't turned on for the organization. Your Anthropic account team turns CMEK on.